Overall ornamental appearance, judged by an ordinary observer, is the measure for design patents, and no claim chart is involved. Anthropic's claude-for-legal ip-legal plugin cites *Egyptian Goddess, Inc. v. Swisa, Inc.*, 543 F.3d 665 (Fed. Cir. 2008) (en banc) for that test. Because it differs entirely from utility patent analysis, a design-patent overlap found during freedom-to-operate work becomes its own workstream, handed to design patent counsel and to the design patent branch of `infringement-triage`. The skill that declines the analysis and does the routing is `fto-triage`.